An operations engineer named Tomasz keeps an Admin API key in his secrets vault for administrative scripts. He is now writing one that edits the record of a deployment bot's identity, and he plans to reuse the same key.

That plan will not work. The Claude API's Update Service Account endpoint, `POST /v1/organizations/service_accounts/{service_account_id}`, does not accept Admin API keys. It requires an OAuth access token that carries the `org:admin` scope, and there are two ways to get one. The first is a login with the `ant` command:

```bash
ant auth login --scope org:admin
```

The second is a workload identity federation rule. Tomasz sends the resulting token in the `Authorization: Bearer` header. If his script sets `organization_role` to `admin`, it may need an interactive credential, meaning a user OAuth token or a Console session.